An HR business partner at a manufacturer has been asked to bring in a safety trainer and does not know what kind of working relationship the plan amounts to. Step 4 of the worker-classification skill, part of the employment-legal plugin in Anthropic's claude-for-legal repository, has Claude state the most accurate label for a proposed engagement, based on the results of the researched tests. There are five options:

- Employee (W-2)
- Independent Contractor (1099)
- Temp via staffing agency
- Vendor/SOW, a company-to-company engagement
- Unclear / close call

The last option applies when the facts cut both ways under one or more tests. In that case Claude must state which test is the problem and why. The skill covers proposed arrangements only, and the plugin describes every output as a draft for attorney review rather than a legal conclusion.